Yuki found a community-made chat plugin, installed it, and launched Claude Code with the plugin passed to `--channels`. Claude Code opened without crashing, so she kept working, but no messages from the chat ever came through.

The flag enables Claude Code channels, MCP servers that push events into a running session. During the research preview, `--channels` accepts only plugins on the effective allowlist. That is the Anthropic-maintained list, whose default approved set is the channel plugins in claude-plugins-official, or the organization's own list if an admin has set the `allowedChannelPlugins` managed setting. A plugin outside the effective list causes no failure at launch: Claude Code starts normally, the channel doesn't register, and the startup notice gives the reason. Yuki can read that notice, then switch to an approved plugin or, in a Team, Enterprise, or Console organization, ask an admin to list hers.